# Troubleshooting Claude Code policy mod tests

These entries cover tests written with `claude-code/testing` for a policy mod, a mod that can refuse another mod before it loads. The running example is `acme-guard`, whose test file is `acme-guard/tests/guard.test.ts`.

**The refusal assertion passes on one machine and fails on another.** Compare the Claude Code versions. On v2.1.326 or later the error message starts like `runner: hooks module left out by acme-guard`, while earlier versions use "refused" in place of "hooks module left out". One regular expression accepts either:

```typescript
expect(message).toMatch(/^runner: (hooks module left out|refused) by acme-guard/)
```

**An ordinary tool call throws an error that names two mods.** The kit loads every mod when the test first calls something on `$`. If that call is `$.tool.call`, a refusal by the policy mod is thrown there. The two names in the message are the stopped mod and the mod that stopped it.

**The second mod loads in the wrong place.** A tier is a mod's place in the order mods run in. Mods written inline in the `plugins` array load as `user`. To load one elsewhere, add a `tier` field to that mod's object.

**You need a known-good baseline.** Run the example file from the `acme-guard` directory:

```bash
claude plugin test
```

It holds two tests: one checks that the policy mod stops a mod that starts a process, and the other checks that it allows a mod that doesn't. Both pass against the example `acme-guard` policy mod published for administrators, left unchanged.